**OK, so Claude asked for my calendar tool, I ran it in Python, and now I'm holding the output. How do I hand it back through the Claude API so Claude knows which request it belongs to?**

Wrap the output in a `tool_result` content block and set its `tool_use_id` to the `id` of the `tool_use` block, the part of Claude's response that requested the call. That matching value links the output to its request. In this Python SDK snippet, `block` is the `tool_use` block, `result` is your tool's output and `response` is Claude's reply:

```python
tool_result = {
    "type": "tool_result",
    "tool_use_id": block.id,
    "content": json.dumps(result),
}
messages.append({"role": "assistant", "content": response.content})
messages.append({"role": "user", "content": [tool_result]})
```

Then call `client.messages.create` again with the updated `messages` list.